`webhook-demo/` is the directory from which `ant apply .` creates the one agent and one self-hosted environment shared by the five webhook variants of the Claude Managed Agents self-hosted sandbox demos, in Anthropic's claude-quickstarts repository. This environment differs from the one the poller demos use. An environment is one queue, and a poller and a webhook handler on the same queue would compete for its sessions.